**What if the HTTPS link that should open my phone app after Sign in with Claude lands in the browser instead?**

Have the server at that URI discard the code and redirect to an error page. The sign-in must finish on the device that started it, so the server shouldn't pass the result to the app.

For on-device Sign in with Claude (a beta service), the kind of app determines the redirect URI, which is the address where `auth.claude.com` sends the browser with the one-time code. A mobile app can use its own HTTPS redirect URI that opens the app, with the server behavior above covering the case where it doesn't. A desktop or CLI app can use a local redirect URI.